# Worked example: reporting on a quarter that ended months ago

An organization owner in the Claude government organization admin portal is asked in September for usage by model during January through March. The longest window in the **Usage** section of the **Analytics** page is **90 days**, which does not stretch back that far. The **Breakdown** tab (beta) solves the problem because it can show days older than 90 days.

**Opening the tab.** The owner goes to **Usage > Analytics** and selects **Breakdown**.

**Splitting the quarter.** A range on this tab is capped at 31 days, so the quarter needs three requests:

| Request | First day | Last day |
|---|---|---|
| 1 | January 1 | January 31 |
| 2 | February 1 | Last day of February |
| 3 | March 1 | March 31 |

January and March each have exactly 31 days, so both fit the limit.

**Running each request.** For January, the owner enters the dates in **First day** and **Last day**, sets **Group by** to group the usage by model, chooses values for **Each row covers** and **Sort by**, and clicks **Apply**. Clicking **Download CSV** then saves the table, which can include up to 50,000 rows. February and March follow the same routine.

**Labeling the report.** The owner notes that the dates are UTC days. **Breakdown** does not use the browser's time zone the way **Overview** does, so "January 31" in these files ends at midnight UTC, not at local midnight.